**After loading a backup into the restored database, do I have to update my connection strings?**

*I'm restoring self-hosted Claude Managed Agents and the backup now sits in `<database>_restored`. Should I point the server config at that name?*

No, your connection settings can stay as they are. The restore procedure for self-hosted Claude Managed Agents swaps the two databases by renaming them: the restored database takes over the name that your current database has, so the existing settings reach it without edits. The database you were running until now isn't removed by the swap. It remains on disk under its old name with `_upgraded` appended, and it stays there until you delete it yourself. This works the same way for Kubernetes and Docker Compose deployments.